`MERCHANT_REQUIRE_HOST_APPROVAL` is a setting that controls how a staged merchant change gets applied in the telecom example of Anthropic's anthropics/commerce-agents repository. By default, the button on the change's preview card applies it. Setting the variable to 0 lets an approval given in chat apply the change.

```bash
MERCHANT_REQUIRE_HOST_APPROVAL=0
```